# Worked example: APEXSEED and APEXLEAF

The infringement-triage skill in the ip-legal plugin of Anthropic's claude-for-legal repository gives this trademark prompt as one of its examples:

```
/ip-legal:infringement-triage "competitor launched a tool called APEXSEED in class 9 — we have APEXLEAF registered in class 9; likely confusion?"
```

The invocation follows the skill's usual pattern, which is the command followed by the facts and the right at issue. A user who typed only `/ip-legal:infringement-triage` would be asked for both.

**Factors.** In trademark mode the skill has Claude walk the confusion test of the relevant circuit. Two further analyses depend on conditions. Dilution is added if the mark is famous, and false advertising is added if a comparative claim is involved. The prompt states neither fact about APEXLEAF or APEXSEED.

**Output.** The user asked whether confusion is likely, and the skill instructs Claude not to answer with a conclusion. Claude is to produce a flag list with direction, sorted into what cuts toward the senior party, what cuts toward the accused and what is mixed. Where Claude is uncertain, it is to flag the point so that the attorney decides. The triage memo is written to the matter folder or the practice outputs folder, with the work-product header applied according to the user's role.

**Close calls.** Suppose one factor could be flagged or left off. The skill regards under-calling as a one-way door, and its trademark illustration is a cease-and-desist that is never sent while the mark goes generic in the market. Its other illustrations are a claim left unchased until the statute of limitations runs and a copied copyrighted work kept on the site. Over-calling is a two-way door because the attorney narrows the list. Claude is told to stay on that side, so the factor gets flagged.